**Q: I'm wiring Zoom RTMS audio into a speech-to-text service. I believe the Zoom plugin's example treats it as 16kHz mono PCM. Correct?**

Correct. The audio example for Zoom RTMS (Realtime Media Streams) in the Zoom plugin, from Anthropic's knowledge-work-plugins repository, gives the format as PCM 16-bit, 16kHz, mono. It decodes the payload with `Buffer.from(message.data, 'base64')` and hands the buffer to a transcription service, naming OpenAI Whisper and Deepgram as examples. The options passed along are `sampleRate: 16000`, `channels: 1` and `format: 'pcm_s16le'`.

```javascript
function processAudio(message) {
  // Audio format: PCM 16-bit, 16kHz, mono
  const audioBuffer = Buffer.from(message.data, 'base64');

  transcriptionService.processChunk(audioBuffer, {
    sampleRate: 16000,
    channels: 1,
    format: 'pcm_s16le'
  });
}
```